**Claude Desktop v3.1623.0 and v4.29.0 with a third-party provider**

Claude Desktop v3.1623.0 and v4.29.0 are the minimum versions that move the environment selector under the prompt box in the **Code** tab when you use a third-party provider such as Amazon Bedrock or Microsoft Foundry. v3.1623.0 or later applies when sessions run on your computer. v4.29.0 or later applies when they run on your organization's infrastructure, and that update comes from your administrator. Your administrator can also tell you where your sessions run if you are unsure.